**Reading the permission mode, prompt UUID or effort level in a hook (Python Agent SDK)**

When a hook callback written with the Python Agent SDK wants the current permission mode, the UUID of the user prompt being processed, or the effort level, it has to allow for the value being absent. These three values live in `permission_mode` (`str`), `prompt_id` (`str`) and `effort` (`HookEffort`), which are the `NotRequired` fields of `BaseHookInput`, the base type of every hook input. Reading them with `.get()` handles a missing key.

```python
def optional_context(hook_input):
    mode = hook_input.get("permission_mode")
    prompt_id = hook_input.get("prompt_id")
    effort = hook_input.get("effort")
    return mode, prompt_id, effort
```